`.tool_input.file_path` is the `jq` filter that pulls the edited file's path out of a hook's input in Claude Code. A plugin script launched by a `PostToolUse` hook with the matcher `Write|Edit`, which runs after Claude writes or edits a file, can store that path in a variable and pass it to Prettier for formatting:

```bash
#!/bin/bash
f=$(jq -r '.tool_input.file_path') && npx prettier --write --ignore-unknown "$f"
```